A freelance developer wrote her own check in an MCP (Model Context Protocol) client to confirm which login server answered. It works out the expected server only after the user returns, and it tidies both URLs before comparing so that small differences pass.

Both habits undermine the defence in SEP-2468, the Final MCP proposal created 2026-03-25 that uses the `iss` (issuer) parameter against OAuth mix-up attacks, where a response gets associated with the wrong authorization server. The mitigation rests on two conditions. First, the client must settle the expected issuer before redirecting the user to the authorization server. Second, the check must be an exact simple string comparison.

She should record the issuer from validated metadata before the redirect, compare the returned `iss` to it without adjustment, and abort the flow if they differ. The current MCP specification remains the authority for changes made after the SEP was finalized.